**Type of `SearchResultBlockParam.Content` in Go**

`SearchResultBlockParam.Content` in the Anthropic Go SDK is a slice of text blocks, typed `[]anthropic.TextBlockParam`. It is the part of a Claude API `search_result` block that carries the text the developer retrieved. Its neighbors `Source` and `Title` are strings, but `Content` is not, so even a single sentence is written as a one-element slice whose element sets `Text`:

```go
Content: []anthropic.TextBlockParam{{Text: "Send the API key in the Authorization header."}},
```

The outer braces belong to the slice and the inner braces to the text block.